# Timeline: a library migration as a Managed Agents workflow run

This walk-through follows one Claude Managed Agents session (beta) in which a developer asks an agent to move 60 services to a new logging library.

**Before the session.** The agent's system prompt states that migrations spanning many services call for a workflow run. The job matches what dynamic workflows are meant for: it has many pieces, the pieces can proceed in parallel, and it is long enough that finishing sooner matters. The developer also sets a session budget of "2000". Budget amounts are in cents, so the cap is $20. It applies to the session's spend with runs included, which matters because each agent in a run uses tokens.

**The request arrives.** The agent writes a workflow, meaning a program that runs many agents in phases and combines their results. This one has three phases: find the call sites, rewrite them, check the changes. A workflow can define its own agents or select them from a list that the developer supplies.

**The run starts.** The server executes the program in the background as one workflow run.

**During the second phase.** The developer asks which log format the new library uses and how the migration is going. The main session thread is free to answer, since the program is doing the orchestration. It checks in on the run and reports progress. Had several workflows been running, it could have checked on those too.

**A closer look.** The developer tracks the run by phase and opens the thread of the agent that handled the billing service. Every thread in a run can be read.